# Decision guide: which content variable to enable in Claude Agent SDK telemetry

OpenTelemetry exports from the Claude Agent SDK (Python or TypeScript) are structural by default. Each span records durations, model names, and tool names, and what the agent reads and writes stays out. Four opt-in environment variables add content. Leave all four unset unless your observability pipeline is approved to store the data the agent handles.

**To see what was asked,** set `OTEL_LOG_USER_PROMPTS=1`. Prompt text appears on `claude_code.user_prompt` events and the `claude_code.interaction` span.

**To see tool inputs,** set `OTEL_LOG_TOOL_DETAILS=1`. It adds:

- arguments such as file paths, shell commands, and search patterns on `claude_code.tool_result` events
- real agent, skill, plugin, and MCP server names on the cost and token metrics
- `classifier_category` on `claude_code.tool_decision` events, which is the policy or built-in rule the auto mode classifier named when it blocked a call

**To see tool output,** set `OTEL_LOG_TOOL_CONTENT=1` with tracing (beta) enabled. A `tool.output` span event on `claude_code.tool` can then hold file contents, Bash output, and MCP tool, WebFetch, and WebSearch results. Each attribute is cut at 60 KB by default, which `CLAUDE_CODE_OTEL_CONTENT_MAX_LENGTH` changes. Tool content in span attributes has its own gates.

**To see full API traffic,** set `OTEL_LOG_RAW_API_BODIES`. Messages API request and response JSON is exported as `claude_code.api_request_body` and `claude_code.api_response_body` log events. The value `1` gives inline bodies truncated at 60 KB by default, and `file:<dir>` writes untruncated bodies to disk with a `body_ref` path in the event. Bodies can include the entire conversation history, with extended-thinking content redacted. Enabling this variable implies consent to everything the other three would reveal.